A newsroom research assistant built on the Claude Messages API has tool definitions that almost never change, a briefing document replaced each morning, and long reporter chats. With one reuse marker after the briefing, the morning swap forces the tools to be processed again as well.

Claude prompt caching permits up to 4 breakpoints in a request, each a block carrying `cache_control`. Several breakpoints serve three purposes: caching sections that change on different schedules, controlling precisely what is cached, and securing a hit when a growing conversation moves the breakpoint 20 or more blocks past the latest cache write.

The newsroom can mark the end of the tools, the end of the briefing, and the final conversation block. A new briefing then leaves the tools entry matching, since `tools` comes first in the prefix. If a top-level `cache_control` field is also used for automatic caching, it takes one of the 4 slots.